Every pilot task the engineer at a regional bus operator gave Claude Fable 5 was small: renaming timetable fields, fixing a date bug, writing a short SQL query. The results were correct, but they told her little about whether the model deserved a bigger role.

Anthropic recommends starting Claude Fable 5 at the top of your difficulty range. Testing it only on simpler workloads tends to undersell its capability range, since it is particularly effective at end-to-end work that takes a person hours, days, or weeks.

The engineer should pick something harder than she would have assigned to a prior model, such as the long-postponed rewrite of the route-planning service. She then has Claude Fable 5 scope the job, ask her clarifying questions about what is unclear, and carry the work out.